**When is a bundled script better than letting Claude write the code?**

*I've built plenty of Agent Skills for Claude Code using instructions alone. What kinds of jobs justify shipping an actual script?*

Three kinds of work benefit most:

- Environment validation.
- Data transformations that need to come out consistent.
- Operations that are more reliable as tested code than as generated code.

A script placed in the skill's directory also keeps context use low, because it can execute without its contents being loaded and only its output consumes tokens. To get that benefit, write the instruction in SKILL.md so that it tells Claude to run the script rather than read it.